`output_format` is the `ClaudeAgentOptions` setting in the Python Claude Agent SDK that makes a tool-using agent return JSON validated against a schema. Its value is a dict with `"type": "json_schema"` and a `"schema"`; here `todo_schema` stands for a JSON Schema dict describing TODO comments. The code iterates with `async for` and reads data only from a `ResultMessage` that is not an error and has `structured_output`.

```python
from claude_agent_sdk import query, ClaudeAgentOptions, ResultMessage

async def main():
    try:
        async for message in query(
            prompt="Find all TODO comments in this codebase and identify who added them",
            options=ClaudeAgentOptions(
                output_format={"type": "json_schema", "schema": todo_schema}
            ),
        ):
            if (
                isinstance(message, ResultMessage)
                and not message.is_error
                and message.structured_output
            ):
                print(message.structured_output)
    except Exception as error:
        print(f"Session ended with an error: {error}")
```